**New to TinyFish for Claude here. What are the main pieces I should understand first?**

Three core tools make up the workflow of the TinyFish plugin for Claude. The first is web search, which finds relevant pages and news across the public web. The second is fetch, which reads a web page and extracts its content. The third is the web agent, which automates website tasks that static fetching can't reach. Put simply, search locates pages, fetch reads them, and the web agent takes over when a task needs more than retrieving what a page contains.